**Q: My understanding is that I position the concepts myself in a Playground concept map, but there's also a button that arranges them for me. Correct?**

Yes, both exist. In the concept-map template of the playground skill, from the Playground plugin in anthropics/claude-plugins-official, you arrange the nodes (the concepts) by dragging them on the canvas, so that the spatial layout reflects your mental model. The action buttons include auto-layout, which is force-directed, along with buttons to clear edges and to reset. You also decide which nodes to include: each node has a toggle or checkbox that hides or shows that concept. Dragging handles arrangement, the per-node toggle or checkbox handles inclusion, and the buttons handle the actions.